**List RBAC Groups and Get RBAC Group (Claude organization API)**

List RBAC Groups and Get RBAC Group are two read operations in the Claude platform's organization API, and both use the GET method. List RBAC Groups lists the RBAC Groups (groups of Users that can have roles attached) in the Claude Enterprise tenant. Get RBAC Group takes a `rbac_group_id` in the path and retrieves that single group.

```
GET /v1/organizations/rbac_groups
GET /v1/organizations/rbac_groups/{rbac_group_id}
```